**`type: "agent"` (Claude Code hooks, experimental)**

`type: "agent"` defines an agent hook. When its matcher matches, Claude Code spawns a subagent that can use tools like Read, Grep and Glob to verify conditions, and the subagent then returns a decision. This differs from a prompt hook, which is a single-turn evaluation by a Claude model. Agent hooks are experimental and may change.